**How do I register an MCP resource in the TypeScript SDK v2, and how do I handle URIs with a variable part, like a user ID?**

Call `server.registerResource` with a name, a URI, metadata (`title`, `description`, `mimeType`) and a handler. For a fixed URI the handler is `async (uri, ctx) => ...`, and it returns a `contents` array whose entries hold `uri: uri.href`, `mimeType` and `text`:

```typescript
server.registerResource(
  "example-teams",
  "example://teams",
  { title: "Teams", description: "Every team in the Example workspace", mimeType: "application/json" },
  async (uri, ctx) => {
    const teams = await apiRequest<unknown>("teams", {}, ctx.mcpReq.signal);
    return { contents: [{ uri: uri.href, mimeType: "application/json", text: JSON.stringify(teams) }] };
  }
);
```

`apiRequest` is the server's own helper for calling its upstream API. For a variable part, replace the fixed URI with `new ResourceTemplate("example://users/{userId}", { list: undefined })`. The matched variables then arrive as the second argument: `async (uri, { userId }, ctx) => ...`.